`max_list_cost`, the cap of a Claude Managed Agents session budget, can be updated to a higher or lower value, provided the new value is strictly greater than the list cost already consumed. Otherwise the API returns a 400 with this message:

```
budget.max_list_cost must be greater than the session's consumed list cost
```

A paused session has usually consumed a fraction more than its old cap, so the new value should be computed from the reported `usage.list_cost` and not from the previous `max_list_cost`.